**localStorage and gateway credentials in Claude for Microsoft 365**

The browser's localStorage, inside the add-in's sandboxed iframe, is where the Claude Office add-in keeps the credentials a user enters for an LLM gateway connection. These credentials stay local and are not synced to Anthropic's servers. Claude Code uses the operating system's keychain, but the Office add-in can't, because it runs in a sandboxed iframe within Microsoft applications. Users should therefore enter only tokens issued by the gateway and never raw cloud-provider credentials.